**Q: A colleague told me that "Ask Link" in the Intralinks DealCentre AI connector answers only from the deal's own files and shows where each answer came from. Is that right?**

Your colleague has it right. "Ask Link" is an AI tool in the Intralinks DealCentre AI MCP (Model Context Protocol) server, the connector on the Claude marketplace that links Claude to a user's DealCentre deals. It takes questions in natural language and, in the listing's words, answers them "using only the deal's own documents as source material." The answers come with citations back to the underlying files, so a person doing due diligence can see which data room documents a given answer draws on.